A support-ticket classifier might define a tool that never runs and force Claude to call it, purely to read the arguments as JSON. On Claude Opus 5.6 or Claude Sonnet 5.6, that design stops working: the Claude API returns a 400 for the `tool_choice` types `any` and `tool`, which are the ones that force a call. Since the classifier wanted JSON and not an action, it should ask for the JSON through structured outputs instead. The request setting for that feature is `output_config.format`.